**"Today's speed" in a Claude API latency report**

"Today's speed" is the opening part of a Claude API latency optimization report. Its figure comes from logs. When logs don't provide one, the entry reads "not measured yet". A timed run then measures the current speed beside each change under test, so the baseline used for a comparison always comes from the same run as the changed setup. Earlier numbers are unsuitable for that comparison, because latency varies with traffic load and time of day.